**Describing one browser tab to the Claude Messages API**

You choose the identifier for each tab yourself: a non-empty string of up to 4096 characters that no other tab in the same inventory uses, sent as `tab_id`. The page's `title` and `url` share that 4096-character ceiling, but either can be an empty string. Whether the tab is the active one is given by the optional `active` boolean. These fields form an entry in the `tabs` array of a `browser_state` block.

```json
{"tab_id": "blank-tab", "title": "", "url": ""}
```